Significantly faster output token generation for a Managed Agents agent on Amazon Bedrock comes at premium pricing, through the `fast` inference mode. Only some models support it, and pairing it with one that does not is rejected at create time. The other mode, `standard`, is the default. To see which applies, read `model.speed` from the `anthropic_beta_bedrock_agent` data source in the Anthropic Terraform provider.

```hcl
data "anthropic_beta_bedrock_agent" "lookup" {
  agent_id = "<agent ID>"
}

output "uses_fast_mode" {
  value = data.anthropic_beta_bedrock_agent.lookup.model.speed == "fast"
}
```